**Design note: adopting evaluation-first prompt development for a Claude API application**

**Context.** Our application sends prompts to Claude through the Claude API. Reliability depends on two practices that complement each other: prompt engineering, which provides techniques for writing better prompts, and prompt evaluation, which measures how well the prompts actually work. The team has practiced the first and relied on a few manual trials in place of the second.

**Decision.** Every drafted prompt goes through an evaluation pipeline, meaning automated testing that scores the prompt. Revisions are then guided by objective metrics.

**Why a pipeline.** Manual trials cover a small number of inputs. A pipeline reports objective metrics on a prompt's performance across a broader range of test cases, which makes prompt development systematic and driven by data.

**Expected benefits.**

1. Weaknesses surface before they turn into production issues.
2. Two versions of a prompt can be compared objectively.
3. Each iteration rests on a measurable improvement, so the team can revise with confidence.
4. The resulting AI application is more reliable.

**Trade-off accepted.** Scoring a prompt and iterating on metrics takes more work and costs more than ad hoc testing. In return it gives much more confidence in the prompt's reliability, and that confidence is the reason for the decision.

**Effect on daily work.** Developers keep using prompt engineering techniques to draft and revise. The change is in how a revision gets judged. A developer who proposes new wording runs it through the pipeline, and the team looks at the scores of the old and new versions to decide which one to keep.